**Q: What does my app need to request in Zoom Scheduler to generate a one-time booking link? And is creating a share covered by the same permission?**

They are two different write scopes. The one-time link is the "Single use link" endpoint, in the scheduling links group, and it uses the granular OAuth scope `scheduler:write:single_use_link` or `scheduler:write:single_use_link:admin`. "Create shares", in the shares group, uses `scheduler:write:share` or `scheduler:write:share:admin`. These pairings come from `granular-scopes.md`, the OAuth reference file of the Zoom plugin in Anthropic's knowledge-work-plugins repository. Like other Zoom Scheduler endpoints, each is listed with an unsuffixed scope and an `:admin` variant. The share scope is singular, `share`, even though the endpoint title says "shares".